**Can a documentation person become an MCP Maintainer, and who signs off?**

*Nearly all my work on the Model Context Protocol (MCP) is docs. I figured Maintainer was for coders only.*

It isn't limited to coders. SEP-2148, the MCP Contributor Ladder created 2026-01-15, says every contribution pathway can lead to Maintainer, the role that takes operational responsibility for a specific area. The scope you receive lines up with the type of contribution you make, so yours would reflect your documentation work. Two steps are involved in sign-off: an existing Maintainer or a Core Maintainer sponsors you, and the Core Maintainers, who hold final authority over MCP's technical direction, approve the appointment.